A developer building a warehouse inventory agent starts one container per job. His entry script has grown a block of code that copies job identifiers from environment variables into function arguments.

That copying is optional. In Claude Managed Agents (beta), the self-hosted helper `EnvironmentWorker` has `handle_item()` (TypeScript: `handleItem()`; Go: `HandleItem()`), which handles one already claimed work item. It accepts four values and reads the matching variable for any that are omitted:

| Python | TypeScript | Go | Variable |
| --- | --- | --- | --- |
| `work_id` | `workId` | `WorkID` | `ANTHROPIC_WORK_ID` |
| `session_id` | `sessionId` | `SessionID` | `ANTHROPIC_SESSION_ID` |
| `environment_id` | `environmentId` | `EnvironmentID` | `ANTHROPIC_ENVIRONMENT_ID` |
| `work_secret` | `workSecret` | `WorkSecret` | `ANTHROPIC_WORK_SECRET` |

With all four variables set in the container, he can leave the arguments out. The `ant beta:worker poll --on-work` poller gives his script the first three, and he sets `ANTHROPIC_WORK_SECRET` himself.